A travel-expense startup has an agent that logs in to airline portals to fetch receipts. Every customer's job runs in one long-lived Chromium on the build server, as root, with the home directory visible. The team wants a safer layout before launch.

For the browser toolset in the Claude Python and TypeScript SDKs (beta), which lets Claude operate a browser through a driver you supply, the recommended setup gives each session its own dedicated container or VM with minimal privileges. Inside it, the browser runs as a non-root user, on a read-only root filesystem if the browser tolerates one. The only host mounts are the upload and download directories you configured, and none at all if you configured none. Credentials stay out of the environment, and each session begins with a fresh browser profile. The browser should also have no filesystem in common with any other tool that Claude can call.